A UX researcher has a folder with a flow spec and her company's design system files, and sessions with participants start tomorrow. She has never asked an AI tool for a prototype and doesn't know how to phrase the request.

In Claude Cowork, she points Cowork at that folder and pastes this suggested prompt:

```
Build a clickable HTML prototype of the flow in this folder using only components from our design system library. Wire up the navigation, use realistic placeholder data, and write it to prototype/index.html so I can click through in a browser.
```

The prompt restricts the build to her team's own components, asks for navigation that works and for believable data, and names the output file. It works even without the Design plugin installed. When Cowork finishes, she opens `prototype/index.html` in a browser and clicks through the flow.